**Do I have to switch on reasoning for Claude Opus 5.5, or is there a setting I've overlooked? My PHP call has no option for it at all.**

You haven't overlooked anything. Claude Opus 5.5, Claude Opus 5.6 and Claude Sonnet 5.6 always think, so a request made with the Anthropic PHP SDK gets thinking with no `thinking:` argument:

```php
$message = $client->messages->create(
    model: 'claude-opus-5-6',
    maxTokens: 16000,
    messages: [['role' => 'user', 'content' => 'Solve: 27 * 453']],
);
```

If you prefer to be explicit, `thinking: ['type' => 'adaptive']` is accepted on all three models and is equivalent to omitting the argument. Adaptive means that Claude decides when and how much to think. Other values are a different matter: `['type' => 'disabled']` and a thinking budget both return a 400 on these models.